A property-management company gave its agent on the Claude API 140 tools, covering leases, repairs, invoices, parking permits and utility readings. A tenant who reports a leaking tap needs two of them, yet every request carries all 140 schemas, the definitions that tell Claude each tool's name and arguments. The developer dislikes filling the context with definitions that go unused.

Tool search is built for this shape of agent: many tools are available, only a few matter for any one request, and you don't want every schema in context upfront. With tool search, Claude searches the tool set itself and loads only the schemas that are relevant. For the leaking tap, the repair-related definitions enter the context, while the parking and invoice definitions stay out until a request calls for them.